The eval-audit-and-sweep skill from Anthropic's "Picking the Right Model" workshop includes a step called "Check in before launching." In it, Claude is told to use `AskUserQuestion` to confirm four items in one pass: which models the user has access to, how many examples to run per cell of the sweep grid, how many trials to average over, and a concurrency cap if the user is worried about rate limits.